Claude Mythos 5.1 is the same model as Claude Fable 5.1, offered under a restricted access policy. Its specifications match those of Claude Fable 5.1, and so does its pricing. What sets it apart is who can use it: Anthropic makes Claude Mythos 5.1 available only to organizations that have been verified through one of Anthropic's verification programs. An organization without that verification cannot use Claude Mythos 5.1.